# Troubleshooting: requests to Claude Platform on AWS fail before any inference happens

Claude Platform on AWS is Anthropic's Claude API offered through an AWS account. Its gateway calls AWS Security Token Service (STS) as the calling principal, obtains a JWT, and forwards that token to Anthropic. Two setup gaps break this exchange.

## Symptom: every request fails with a federation error

**Cause:** Outbound web identity federation is not enabled in the AWS account.

**Fix:** Enable it before sending the first request. It is a one-time step for each AWS account that has not used Claude Platform on AWS. Teams arriving from Amazon Bedrock should add it to their plan, since Bedrock has no such requirement.

## Symptom: 403 `permission_error` that names an STS action

**Cause:** The principal lacks `sts:GetWebIdentityToken`, `sts:TagGetWebIdentityToken`, or both. Each caller needs the pair, whether it signs with SigV4 or presents an API key. Granting the `aws-external-anthropic` actions does not compensate for a missing STS permission.

**Fix:** Read the error message, which identifies the denied action, then check how the principal gets its permissions:

- Administrator access already covers both STS actions.
- So do the AWS managed policies `AnthropicFullAccess`, `AnthropicLimitedAccess` and `AnthropicReadOnlyAccess`.
- A custom policy has to grant the two actions explicitly.

## Additional check for API key callers

A principal that uses an API key needs one more permission than a SigV4 caller: `aws-external-anthropic:CallWithBearerToken`. This action works at the authentication layer, has no route of its own, and does not bind to a workspace ARN. Allow it in a statement whose resource is `"*"`:

```json
{
  "Effect": "Allow",
  "Action": "aws-external-anthropic:CallWithBearerToken",
  "Resource": "*"
}
```